The call went well. Jonas presented his Model Context Protocol (MCP) authorization proposal, participants were supportive, and he drafted a message telling his manager that the change was approved.

He should hold that message. The MCP Authorization Interest Group does not accept SEPs (proposals in MCP's SEP process) or extensions; accepting them is out of its scope. The group gives feedback and signals support, and its rough consensus is recorded in meeting notes that sponsors and Core Maintainers can draw on. SEP sponsorship follows the SEP guidelines, and acceptance remains with Maintainers and Core Maintainers. Jonas can accurately report that the Interest Group signalled support. His proposal still depends on sponsorship under the SEP guidelines and on a decision from Maintainers and Core Maintainers.